**Putting Claude's Slack settings through infrastructure review**

*Q: Every infra change at my company gets reviewed as Terraform, but Claude's Slack behavior gets changed ad hoc. Do I have to write my own API wrapper to fix that?*

You don't need a wrapper. Anthropic's Terraform provider includes resources named `anthropic_beta_claude_tag_*`, and they make the Claude Tag API calls on your behalf. Two examples are `anthropic_beta_claude_tag_slack_channel` for a channel and `anthropic_beta_claude_tag_slack_workspace` for a workspace.

Once a channel's or workspace's settings live in those resources, a change to how Claude behaves in Slack is a configuration change, reviewed the same way as the rest of your infrastructure. The Claude Tag API is in beta and limited to Claude Enterprise organizations.